**Desktop extensions as secure proxies**

Desktop extensions are built by enterprises to act as secure proxies to internal Model Context Protocol (MCP) servers. A desktop extension is an installable package for Claude Desktop that runs an MCP server locally on the user's machine. In the proxy role, it gives the enterprise complete control over access, authentication and audit logs while the enterprise maintains its zero-trust architecture.